**New here. What is a "connector" in the Code tab of Claude Desktop, and what can Claude do with one?**

A connector is an MCP server with a graphical setup flow, and it links Claude Code in the Desktop app to an external tool such as GitHub, Slack, or Linear. After a connector is in place, Claude works with that tool directly: it can read your calendar, send messages, and create issues. If you lose track of what's available, ask Claude in the chat which connectors are configured in your session. You add connectors in a local or SSH session with a Claude account, starting from the **+** button next to the prompt box.